**Is there a separate compliance event for renaming a Claude chat versus changing its model?**

Both fall under one type in the Claude Compliance API activity feed (`GET /v1/compliance/activities`): `claude_chat_updated`, which records that a chat's metadata, such as its name or model, was updated. The activity always has `claude_chat_id`, the tagged ID of the updated conversation. If the chat belongs to a project, `claude_project_id` can give that project's tagged ID, such as "claude_proj_01HX..."; this field is optional and nullable. An optional `acted_through` field names software known to have made the update on the actor's behalf. Tag changes are recorded under their own type, `claude_chat_tags_updated`.

```json
{
  "type": "claude_chat_updated",
  "claude_chat_id": "claude_chat_01HX...",
  "claude_project_id": "claude_proj_01HX..."
}
```